Greg's company has stopped using Gong, and he wants Claude's access to it gone entirely. Three keys were entered over time, and he expects to hunt down each one separately.

Claude Tag can remove a connector together with all its credentials in one action. As an admin with the **Owner** role or the **Claude Tag Admin** permission, Greg opens **Organization settings > Claude Tag**, selects the **Claude's connectors** tab under **Claude's access**, selects Gong, and chooses **Remove connector** from the menu at the top of its page.

One check comes first. If a bundle, a group of access on the **Bundles** tab, holds one of the connector's credentials, that credential has to be deleted on the bundle's page beforehand. The **Set by** column of the **Access from** table names the bundle for such a credential. Greg deletes that key on the bundle's page, then removes the connector.